Each night a podcast network runs a job that researches the next day's guests. One night the job hangs: the client keeps waiting for the agent to try again, and nothing arrives. No one has edited the agent's list of permitted sites since it was accepted.

Acceptance at save time is not the last check in Claude Managed Agents. A session validates the `web_search` and `web_fetch` configuration again when it first initializes the tool. If a setting that passed earlier is no longer valid, the session emits a `session.error` event and moves to `idle`. It does not retry.

The job's client therefore needs to watch for `session.error` instead of waiting it out. To get moving again, the developer corrects the setting through a session tools update, makes the same change on the agent for future sessions, and sends a new `user.message`.